**How to Read Four Surprises in riv2025-long-horizon-coding-agent-demo**

Anthropic's archived `riv2025-long-horizon-coding-agent-demo` repository holds a coding agent that turns GitHub issues into web applications on AWS Bedrock AgentCore. Its `ONBOARDING.md` guide explains several things that can look like faults.

**A shell command on `tests.json` is refused.** Treat this as intended. The security layer blocks bash commands that reach `tests.json` by way of `sed`, `awk`, `jq`, `python3`, redirection and the like. The permitted route is the Edit tool with screenshot verification, so the agent cannot "just fix" the JSON from the shell.

**The `agent-runtime` branch has vanished.** Find out whether someone ran the reset target:

```bash
make reset
```

That command removes the branch from both the local clone and the remote. `agent-runtime` exists purely as the output target for the current build, and the guide says not to put anything you care about on it.

**`logger.info()` lines are missing from CloudWatch.** Confirm that `aws-opentelemetry-distro` (>=0.13.0) is installed. This package, the AWS Distro for OpenTelemetry (ADOT), is required for those lines to be delivered. A second package, `opentelemetry-api` (>=1.20.0), covers session ID trace propagation.

**The order of infrastructure and handler work is in doubt.** The guide marked the CDK-first deployment flow as not yet validated. Commit `3744400` added prompt changes to enforce "wait for CDK deploy before writing handlers", and no live run had tested them as of 2026-02-20. In the guide's judgment the changes looked right but might have edge cases. Its advice was to watch the next live run closely in CloudWatch for SSM polling activity.